**Lab exercise: read `usage` on a cached Claude API request with thinking (Python)**

*Aim.* Work out how much of the context window a request's input occupied. The context window is the text a Claude model can reference while responding, its own output included.

*Step 1: estimate.* Before sending the request, run it through the token counting API and note the estimate.

*Step 2: measure.* Send the request. Every response reports what the request consumed in its `usage` field. With prompt caching in use, the input count is split across three fields. Here are sample values, held in a Python dictionary:

```python
usage = {
    "input_tokens": 1200,
    "cache_read_input_tokens": 84000,
    "cache_creation_input_tokens": 6500,
}

window_input = (
    usage["input_tokens"]
    + usage["cache_read_input_tokens"]
    + usage["cache_creation_input_tokens"]
)
print(window_input)  # 91700
```

The input took 91,700 tokens, not 1,200. All three fields count toward the window, so caching frees no space in it.

*Step 3: account for thinking.* Suppose thinking is enabled and `max_tokens` is 16,000. Thinking tokens are a subset of `max_tokens`, not an extra allowance. If Claude thinks for 9,000 tokens, at most 7,000 remain for the rest of the output. Those thinking tokens also count toward the context window limit, like all other input and output tokens, and toward rate limits.

*Step 4: repeat.* On a model with adaptive thinking, a mode in which Claude determines its thinking allocation dynamically, send the request several times. Expect thinking token usage to vary from request to request, so a single run does not give a fixed figure to plan around.